A dental office manager has drafted three hundred lines of instructions for Claude covering supply reordering, all in one long block, and asks how to organize them.

The skill authoring reference in Anthropic's Small Business plugin prescribes this layout for the body of a skill's `SKILL.md`, with numbered steps that match the rest of the plugin:

```markdown
# <Skill Name>

<One or two lines on what this is for and why it matters.>

## Step 1 — <verb phrase>

<What to do. Explain why where the reason isn't obvious.>

## Step 2 — <verb phrase>

...

## What not to do

- **<The mistake>** — <why it matters>

## Reference files

- `reference/<file>.md` — <what's in it and when to read it>
```

The body should stay under about 125 lines, so her draft is too long. She moves the detail into files in the skill's `reference/` folder, which loads only when needed, and lists each one under "Reference files."